**`claude-tag-wif-gateway-sample`**

`claude-tag-wif-gateway-sample` is Anthropic's sample gateway for Claude Tag Federated agent access, located at `https://github.com/anthropics/claude-tag-wif-gateway-sample`. Written in Python, it verifies the identity token, the signed JWT that Claude presents instead of a stored credential. It pins subjects (the `sub` values that name an organization and agent) either exactly or by organization, and it comes with offline tests.